Provisional mode is an option in the use-case-triage skill of the privacy-legal plugin, part of Anthropic's claude-for-legal repository. It starts when the user says "provisional." Claude then runs the triage as usual but on generic defaults: a middle risk appetite, a lawyer role, US jurisdiction (the CCPA plus common federal sectoral baselines) and no playbook. Having no playbook means that the processing activity is classified from general privacy-law principles instead of being matched against commitments configured in the team's practice profile.